An advisor, in Claude Managed Agents (beta), is a model that the session's primary thread can consult in the middle of a turn. It gives strategic guidance, such as planning an approach, moving past an obstacle or reviewing work before finishing. The system prompt can say when to consult it, as in this Python SDK example. Advisor models are unavailable on Amazon Bedrock.

```python
agent = client.beta.agents.create(
    name="Backend engineer",
    model="claude-sonnet-5",
    system="You implement backend features end to end. Consult the advisor before major backend design decisions.",
    multiagent={
        "type": "multiagent_20261001",
        "advisor": {"type": "enabled", "model": "claude-opus-5-6"},
    },
)
```